**Q: I run a research assistant on the Claude API. Will lowering effort wreck the answers?**

Probably not, but measure it. Effort, set through `output_config.effort` on Claude models that expose it, scales thinking and tool-call depth without changing the model. In Anthropic's published runs, the curves of accuracy against effort were nearly flat for research and knowledge work. The `low` setting gave up a few points and took a third to a half off cost per task. The `medium` setting matched the accuracy of `high` for noticeably less money, and `high` bought nothing measurable over `medium`. Lower effort is also faster. These results are directional, and curves differ by model and workload, so test each level on your own sample requests before choosing one.